A board-game rules assistant lets its developer swap Claude models through an environment variable. Before adding a tuning step that tries different token-spending levels, the developer needs to know which model IDs qualify.

That step is a comparison of effort levels, effort being the Claude API setting for how many tokens Claude spends on a response. The supported models, by family, are:

- **Opus:** `claude-opus-5-6`, `claude-opus-5-5`, `claude-opus-5`, `claude-opus-4-8`, `claude-opus-4-7`, `claude-opus-4-6`, `claude-opus-4-5-20251101`
- **Sonnet:** `claude-sonnet-5-6`, `claude-sonnet-5-5`, `claude-sonnet-5`, `claude-sonnet-4-6`
- **Haiku:** `claude-haiku-5-5`
- **Fable:** `claude-fable-5-2`, `claude-fable-5-1`, `claude-fable-5`
- **Mythos:** `claude-mythos-5-2`, `claude-mythos-5-1`, `claude-mythos-5`, `claude-mythos-preview`

A place on this list does not mean a model offers every level. The tuning step should skip any of `low`, `medium`, `high`, `xhigh` and `max` that the selected model lacks, with `xhigh` and `max` limited to certain models. It should also run separately per model, because each is calibrated differently.